**One Claude model, tighter budget: what's the order of operations?**

*Finance wants our Claude API agent cheaper, and I can accept a little less intelligence. No second model, please. What can I adjust?*

Five levers set where a single Claude model sits between cost and intelligence: model choice, effort (a level chosen per request), re-running failures at a higher setting, budgets and caps, and an elapsed-time clock.

Where to begin depends on one check. If the model you run has a newer version, test that upgrade first, on your own tasks, since a newer model can raise or lower cost per task. If no newer version exists, start with an effort sweep, trying different effort levels on your current model.